**Custom skill (Claude)**

A custom skill for Claude is a folder that contains a `SKILL.md` file of instructions. The folder can also carry scripts and reference files, but those are optional. Claude loads the skill when a task matches the skill's description, which is a short statement in `SKILL.md` of what the skill does and when to use it. Custom skills follow the Agent Skills specification, published at https://agentskills.io/specification, and that specification has more in-depth information on the format.